A developer has cloned the email-agent demo from Anthropic's anthropics/claude-agent-sdk-demos repository and wants to know how the email tables change over time. She has been opening the database by hand and guessing which columns a newer version of the demo expects.

The demo keeps those changes as SQL migration files in its `database/migrations` directory. A migration is a SQL script that evolves the schema of the email database, and that directory is where such scripts are found. One migration available there is `add-imap-uid.sql`, which adds an `imap_uid` column to the `emails` table. Rather than editing tables manually, she can read the files in `database/migrations` and apply one to the database, for example with the SQLite CLI:

```bash
sqlite3 database/emails.db < database/migrations/add-imap-uid.sql
```